"The Claude Cowork product guide," published by Anthropic on June 5, 2026, covers the first steps with Claude Cowork: setup and system requirements, the permissions model, and what to try first. It also presents seven common workflows for the knowledge work agent. Research briefs, meeting prep and recurring reports are three of the seven that Anthropic names.